In the Message Batches API, Claude handles submitted Messages requests asynchronously, and the developer collects the results after processing ends. That design depends on server-side storage: a batch's inputs and its outputs both have to be held until the batch completes and the results are retrieved. Batch data is retained for up to 29 days from creation. The required storage and this retention period together make batch processing ineligible for zero data retention (ZDR).